Lars wants Claude Code to remember his remote servers' tool lists between sessions, as it did some versions ago, except for one server he is building whose tools change daily.

The feature is the MCP (Model Context Protocol) discovery cache, which saves the tool list of a remote HTTP or SSE server for later sessions and requires Claude Code v2.1.221 or later. Before v2.1.238 it was on by default. Now it is off by default unless a gradual rollout has enabled it for the account. Setting `MCP_DISCOVERY_CACHE=1` turns it on, and `0` opts out of the rollout.

To exclude a single server, Lars sets `discoveryCache` to `false` in that server's configuration:

```json
{
  "mcpServers": {
    "example": {
      "type": "http",
      "url": "https://mcp.example.com/mcp",
      "discoveryCache": false
    }
  }
}
```